Bugs, security vulnerabilities, and other problems can remain in a GitHub pull request even after Code Review has commented on it, PR Steward has pushed fixes, and Claude Approvals has applied the team's policy. The reason is that these three agents, known together as Claude Ship and offered on Team and Enterprise plans, rely on AI and may overlook issues. An absence of findings therefore doesn't prove that a change is free of defects.